The desktop team at an engineering consultancy has a long queue for rolling out new browser add-ons. Meanwhile, Lucía's bid writers want Claude to look things up on websites while they prepare proposals in the Claude Desktop app on the firm's Enterprise plan.

They may not need to wait. Claude Cowork has a browser built into the Claude Desktop app, and it doesn't require Claude in Chrome, the extension that lets Claude read, click and navigate websites. On Enterprise plans the built-in browser is on by default, and it is managed from Organization settings > Capabilities. The extension has its own page, Organization settings > Claude in Chrome. An organization can enable Claude in Chrome, the built-in browser, both or neither, so the firm can run with the built-in browser alone and decide about the extension later.